A deactivated SDK Key has two remedies in the Zoom Meeting SDK for Web: re-enable it in Marketplace, or create a new app. The SDK reports this state as `3710` API_KEY_DISABLED. When the SDK Key or Client ID is invalid instead of switched off, the developer should verify the SDK credentials in Marketplace, and the code is `3704` API_KEY_INVALID. Both entries appear among the authentication errors in the error-code reference shipped with the Zoom plugin, a Claude plugin for building and debugging Zoom integrations.